**`allowManaged*Only` locks set below the winning source**

The `allowManaged*Only` locks behave differently when an admin source below the winning managed source sets them, for example the file when an HKLM policy is the source Claude Code selects. Both sandbox locks, `allowManagedDomainsOnly` and `allowManagedReadPathsOnly`, still apply. `allowManagedPermissionRulesOnly` still blocks allow rules and `additionalDirectories` from parent settings, which launching apps supply. Two effects need the winning source by default: the hooks lock `allowManagedHooksOnly`, and the action of `allowManagedPermissionRulesOnly` on the developer's own rules.